Nurses rotate between wards every month at a veterinary hospital, and the operations manager wants the roster tool to move them in and out of the teams that share incoming calls on Zoom Phone. Those teams are call pickup groups, and their membership has its own granular OAuth scopes, the per-endpoint permission strings listed in the partner-built Zoom plugin in the anthropics/knowledge-work-plugins repository.

Membership uses the `call_pickup_group_member` resource, which is separate from the `call_pickup_group` resource for the group itself. Listing members takes `read`, adding members takes `write`, and removing members takes `delete`:

```
phone:read:call_pickup_group_member:admin
phone:write:call_pickup_group_member:admin
phone:delete:call_pickup_group_member:admin
```

All three also come as `:master`, for example `phone:write:call_pickup_group_member:master`. The scope for "List call pickup group members" has no `list_` prefix. A roster tool that checks who is in a group, adds new arrivals and removes people who have left needs all three scopes.